With attachment screening newly running, a ski resort's developer considers the older message screening redundant and plans to switch it off. Both run on the same server for the resort's Claude Enterprise organization.

The two see different content. A file check (beta, turned on with **Check files**) sees covered file uploads on claude.ai. Text that the app sends with the message gets no file check. That includes pasted text, voice text, and plain text or code files that the app reads itself. Only a prompt check can see such text, so a lift schedule pasted into the chat box would go unexamined with prompt checks off.

She should leave **Check prompts and tool calls** on alongside **Check files**. Even then the coverage has a limit: a prompt check might see only part of a long text, or nothing of it.